**Q: My long-running Jira Cloud integration gets `410 Gone` from `/rest/api/3/search`. What happened, and what replaces it?**

That endpoint was removed. `GET/POST /rest/api/3/search` returns `410 Gone` under CHANGE-2046, and the same applies to `/rest/api/3/search/id`, so switching to that path won't help. The endpoint reference in the `jira-api` skill of Anthropic's anthropics/claude-tag-plugins repository says to migrate to `/search/jql`.

The replacement, `GET/POST /rest/api/3/search/jql`, is called enhanced JQL search, JQL being Jira's language for issue queries. It is the only supported issue search in Jira Cloud. When migrating, note that it is paged with `nextPageToken`, returns no total count, and returns only `id` unless you pass `fields`.